Rafael wrote a command that inspects code for problems, but people looking for such a tool might search with words that appear nowhere in its name. One person thinks of it as an audit, another as validation.

The marketplace guide of the plugin-dev command-development skill suggests adding searchable keywords to a Claude Code slash command, placed in an HTML comment in the command file. Its stated purpose is to help users discover the command when they search the marketplace for related functionality. The guide's example is:

```markdown
<!--
KEYWORDS: security, code-review, quality, validation, audit

These keywords help users discover this command when searching
for related functionality in the marketplace.
-->
```

Rafael can follow the same shape: a `KEYWORDS:` line with comma-separated terms covering the different words people might use for what his command does.